**The top-level `type` field in `ant apply` files**

A top-level `type` field is the first signal `ant apply` (`ant` CLI 1.30.0 or later) checks to decide which kind of Claude API resource a file declares while walking a directory. Without it, the immediate parent directory decides: `agents/`, `environments/`, `memory_stores/`, `deployments/`, or `vaults/`. The last fallback is a file name that begins with the kind, like `environment_staging.md`. Vaults skip that fallback, since other tools call their secrets files `vault.yml`. A file such as `vault_staging.yaml` needs `type: vault` or a place in `vaults/`. Vault files require CLI 1.34.0 or later.